Rubric judges and pairwise judges are the graders to prefer over reference-similarity scoring when an eval's reference answers are a model's outputs. The alternative is to have a human verify a sample of those references before relying on them. One rule has no exception in an eval that compares Claude models: when the question is model A versus model B, model A's outputs are never used as the gold answers.